After each beta Messages call to the Claude API, for instance one with compaction enabled, the response has to join the conversation history before the next turn is sent. A Go developer might reach for an assistant-message constructor named `NewBetaAssistantMessage`, but the Anthropic Go SDK ships no such helper. The conversion is done by a method on the response that `client.Beta.Messages.New` returned: `.ToParam()`.

```go
// resp comes from client.Beta.Messages.New(ctx, params)
params.Messages = append(params.Messages, resp.ToParam())
```